Starting the ACME Mobile demo in anthropics/commerce-agents one piece at a time has a prerequisite: run `npm ci` inside `examples/` first. Next, `npm run dev` in `examples/telecom/storefront-web` serves the storefront on port 3002, and the same command in `examples/telecom/merchant-web` serves the portal on port 3102. The telecom API, on port 8002, comes from uvicorn loading the `telecom.api.main:app` application:

```bash
uvicorn telecom.api.main:app --app-dir examples --reload --port 8002
```